A support team lead is drafting prompts for an assistant that answers customer questions. He plans to try several versions over a week, come back to the earlier ones, and have a tool score which version does best.

Playground in the Claude Console had limits on both counts. In its changelog entry "Workbench is now Playground," which announced the rename from Workbench, Anthropic wrote: "Playground doesn't currently save prompt history or evaluate prompts." As of that entry, he could use Playground to run each version and see the full SDK request and the API response, but it would not keep his earlier prompts or evaluate them. He therefore has to keep his own copy of each draft outside Playground and judge the versions some other way.